During an access review, a brewery's IT lead notices that the job runner behind its inventory agent holds `roles/claude.admin`. A contractor granted it to get things working quickly. The sales team now wants a runner of its own, kept apart from inventory's.

The runner is a worker for a Claude Managed Agents self-hosted environment on Claude Models on Google Cloud (Anthropic managed): the process that executes the agent's tools on the brewery's infrastructure. `roles/claude.admin` does work for it, but it adds organization-level access. What the worker needs is `roles/claude.user` on the project, so the lead can grant that instead.

Swapping roles doesn't separate the teams. The worker's role spans every workspace in the project, so giving sales a second workspace isn't enough. Sales should get its own project, and a separate project also means a separate Anthropic organization.